Diego, a freelance game developer, has a habit he wants enforced: the test suite should run before any work session is declared done. His concern is the moment a session wraps up with a step left out, so he needs a check at the end of the work.

In the hookify plugin from Anthropic's claude-plugins-official repository, that moment is the `stop` event, which matches when the agent wants to stop and is meant for completion checks. For rules on this event, the `/hookify` command file suggests checking for missing steps by looking at the transcript or at completion criteria. It lists sample regular expressions for Bash and file rules, but for stop rules its tip is this check for skipped steps.

Diego would set `event: stop` in his rule's frontmatter and give it a descriptive name such as `require-tests-before-stop`, one of the example names in the command file.